`builtinBrowserClientCertificateHosts` and `enforceConsoleSignInOrgList`, two keys added in Claude Desktop v5.11492.0 (2026-11-12), were each read from one place only. The first, which lists sites allowed a client certificate in the built-in browser and preview panes, was read at launch from machine-wide device management. Values in a local configuration file or per-user Windows policy, or served by a bootstrap server or the Admin Console, were ignored. The second, which enforces Required organization for Claude Console sign-in, came from a device profile only; a local file, bootstrap server or Admin Console value had no effect.